After signing in with GitHub at claude.ai/code, a game developer had Claude explore an open-source physics library without trouble. His studio's private repository is another matter, because Claude can't work in it.

With GitHub connected in the browser, a Claude Code cloud session can clone any public repository. Private repositories need one more step: installing the Claude GitHub App on each GitHub account or organization that owns them. The studio's repository belongs to a GitHub organization, so the app goes there, from https://github.com/apps/claude/installations/new, and an owner of that organization may need to approve the installation. Private projects under his own account need the app installed on that account as well.

When claude.ai/code asks for the installation and the timing is inconvenient, the **Skip** button postpones it until later.